Defense framing, also called defensive framing, is how the chronology skill in the litigation-legal plugin of Anthropic's anthropics/claude-for-legal repository tags timeline events for a practitioner disproving a claim. The 🔴 tag goes to events that break elements of the claim (failure of causation, notice, reliance), open statute-of-limitations or jurisdictional defenses, or support affirmative defenses such as release, waiver, assumption of risk and comparative fault. The 🟡 tag covers events that undermine the plaintiff's narrative, and ⚪ denotes background.